Unfinished work and uncopied files are what an operator stands to lose in a rollback to the oldest self-hosted Claude Managed Agents releases. Complete the tasks you need from long Claude Haiku 4.5 sessions first, because past 200,000 tokens of history the next turn ends such a session for good. Copy needed session files too: they can disappear as the old release starts, and only Docker Compose deployments can recover them. Both hazards apply when the redeploy target is 0.16.x or earlier.